**What controls a Claude Code skill's command, trigger and behavior**

The slash command for a Claude Code skill comes from the frontmatter `name` if one is set, and otherwise from the skill's directory: a folder called `summarize-changes` gives `/summarize-changes`. Automatic loading is guided by the `description` field. What Claude actually does during a run is written as markdown below the frontmatter. The YAML block, fenced by `---` lines, and the markdown instructions sit together in one required file, `SKILL.md`.

```text
~/.claude/skills/summarize-changes/SKILL.md   ->   /summarize-changes
```